HCLTech, the global technology company whose partnership with Anthropic was announced on October 21, 2026, provides solutions across a range of industries. As Anthropic listed them, these are financial services, manufacturing, life sciences and healthcare, technology, semiconductor, telecom and media, retail and CPG (consumer packaged goods), and mobility and public services.